An online furniture shop calls the Claude API in two ways. Product descriptions come from Messages API requests, and a returns assistant runs as Managed Agents sessions. When a customer reports a stalled return, the developer searches two unrelated log files and guesses where the time went.

OpenTelemetry tracing covers both workloads. On the Claude API it is available for the Messages API and for Managed Agents, on all models. OpenTelemetry is a vendor-neutral standard that records a request as a trace made of steps called spans.

The developer sets up both SDK tracing and API tracing, which puts a request's SDK and API spans in one trace. For the stalled return, he groups spans by `anthropic.session.id` to see the whole session across traces, including a turn span for each agent turn.